The elements of a civil claim or affirmative defense are controlled by the law of the user's jurisdiction: the governing statute or the pattern jury instruction, such as California's CACI, New York's NYPJI, a federal circuit's pattern charge, or a state-specific pattern. A generic list is therefore only a starting point that has to be confirmed before any mapping begins. Anthropic's claude-for-legal repository states this rule at the top of `element-templates.md`, the file of baseline element lists that the claim-chart skill in its Litigation Counsel plugin (`litigation-legal`) keeps for common causes of action and defenses.